# Checklist: Claude Code hook fields that can be missing

Claude Code passes JSON input to every hook, the handler you attach to a lifecycle event. Several of the common fields in that input appear only under certain conditions. Go through this list before you index into one of them.

- **`prompt_id`.** Has the user typed anything yet? This UUID for the prompt in progress doesn't exist until the first user input. Once it does, it carries the same value as the `prompt.id` attribute on OpenTelemetry events, so it can join a hook's output to telemetry.

- **`scratchpad_dir`.** Is the installation v2.1.257 or later? The field gives the path of the scratchpad directory, the place where Claude keeps temporary working files for the session. Even on a recent version, it is left out if the session has no scratchpad or the temp directory is unavailable.

- **`permission_mode`.** Does your event receive it? Not all do. Where present, the value is one of `"default"`, `"plan"`, `"acceptEdits"`, `"auto"`, `"dontAsk"` or `"bypassPermissions"`. Compare against `"default"` to detect the mode labeled Manual, because `"manual"` is never sent. Scripts already matching `"default"` continue to work.

- **`model`.** Is the installation v2.1.345 or later, and is the event one such as `PreToolUse`, `PostToolUse`, `PermissionRequest`, `Stop` or `SubagentStop`? The value is a model ID like `"claude-opus-4-8"` or `"claude-opus-4-6[1m]"`. In a subagent it names the model that the subagent uses.

- **`context_window`.** The version and event conditions match those of `model`. It is an object, and the token count sits in `context_window_size`, for example `200000` or `1000000`. The auto-compact window can be smaller than this number.

In a Python command hook, read these fields with fallbacks:

```python
import json, sys

data = json.load(sys.stdin)
scratch = data.get("scratchpad_dir")
size = data.get("context_window", {}).get("context_window_size")
```